Survey responses that need sorting into categories and summarizing, business emails and documents with relevant information to pull out, and large volumes of text are all material that Anthropic says Claude can process. For the large volumes of text, Anthropic claims high speed and accuracy. No model version accompanies the claim. Anthropic files these tasks under productivity, one of four use cases on its Claude in Microsoft Foundry page.